**What keeps an agent's shell commands away from my node's kernel when I self-host Claude Managed Agents on Kubernetes?**

A sandboxed runtime does that job. On Kubernetes, self-hosted Claude Managed Agents uses either gVisor or Kata to put a boundary between the commands that agents run and the kernel of the node they run on. Anthropic's recommendation is to use one of the two. The other option is `runc`, the standard container runtime, and it does not provide that separation: commands run under it share the node's kernel. If your nodes are able to run gVisor or Kata, choose one of them for your sandboxes.